# Types, values and optional fields in a strict tool schema

On the Claude API, a tool definition with `strict: true` makes Claude's tool inputs follow the JSON Schema in `input_schema`. The feature, strict tool use, is stable, and its guarantee applies when the stop reason is `tool_use`.

A schema can say more than "this is a string." Writing `{"type": "string", "format": "date"}` constrains a field such as `check_in` to a date, and `{"type": "integer", "enum": [1, 2, 3, 4]}` restricts `guests` to four listed integers. Strictness also doesn't make every property mandatory. Only the names in `required` must be present, so a hotel search can define `guests` and still leave it optional.

These building blocks serve two common purposes. One is getting a single tool's parameters to match its schema exactly. The other is a reliable multistep agent whose several tools all receive guaranteed parameters. This Python SDK request shows the second, with `strict` set separately on each tool:

```python
client = Anthropic()
response = client.messages.create(
    model="claude-opus-5-6",
    max_tokens=1024,
    messages=[{"role": "user", "content": "Help me plan a trip from New York to Paris for 2 people, departing June 1, 2026"}],
    tools=[
        {
            "name": "search_flights",
            "strict": True,
            "input_schema": {
                "type": "object",
                "properties": {
                    "origin": {"type": "string"},
                    "destination": {"type": "string"},
                    "departure_date": {"type": "string", "format": "date"},
                    "travelers": {"type": "integer", "enum": [1, 2, 3, 4, 5, 6]},
                },
                "required": ["origin", "destination", "departure_date"],
                "additionalProperties": False,
            },
        },
        {
            "name": "search_hotels",
            "strict": True,
            "input_schema": {
                "type": "object",
                "properties": {
                    "city": {"type": "string"},
                    "check_in": {"type": "string", "format": "date"},
                    "guests": {"type": "integer", "enum": [1, 2, 3, 4]},
                },
                "required": ["city", "check_in"],
                "additionalProperties": False,
            },
        },
    ],
)
```

Both schemas are objects that carry their own `properties`, their own `required` list and `"additionalProperties": False`. In the flight tool, `travelers` is the optional field. Strict schemas use standard JSON Schema with some limitations, so only a subset of it is supported.